**Where `always_allow` does not belong**

The `always_allow` value of `permission_policy`, the per-tool setting for approving risky actions in Claude Managed Agents (beta), is ruled out in one situation. An agent that reads untrusted input should not have it on any tool that writes files, runs commands, or changes records. The underlying decision has two parts: which tools the agent holds while it reads that input, and which credentials it holds at the same time. Review both lists together.